Claude Code on mobile is the surface for starting and monitoring tasks while you are away from your computer. It works through the Claude app for iOS and Android and covers two kinds of session. Cloud sessions are available from the app. Local sessions, the ones running on your own machine, are reached through Remote Control, the feature that lets another device start or drive them.